# Briefing: who does what in the Zoom plugin's Flutter session join

**Subject.** The "Session Join Pattern" is a Flutter Video SDK example in the Zoom plugin, a Claude plugin for Zoom integrations found at `partner-built/zoom-plugin` in the anthropics/knowledge-work-plugins repository. Its flow has four steps, shared among the backend, the app and the UI.

**The backend.** It owns the first step, which is signing the Video SDK session token. That token is a JWT (JSON Web Token). The app's part is to carry the signed value in the `token` field of its configuration.

**The app.** Steps two and three belong to it: creating a `JoinSessionConfig`, the object that holds the join settings, and then calling `joinSession`. In the minimal version, the app fills five fields. Alongside `token` are `sessionName`, `userName`, `audioOptions` and `videoOptions`. The last two are the audio and video settings, and the example writes them as Dart maps of keys and values:

```dart
final joinConfig = JoinSessionConfig(
  sessionName: 'my-session',
  token: '<VIDEO_SDK_JWT>',
  userName: 'Mobile User',
  audioOptions: {'connect': true, 'mute': true},
  videoOptions: {'localVideoOn': true},
);
await zoom.joinSession(joinConfig);
```

The audio map sets both `'connect'` and `'mute'` to `true`, while the video map sets `'localVideoOn'` to `true`.

**The UI.** The fourth step is reactive. After the join call, the interface responds to session and user event callbacks.

**Order of work.** The sequence runs from signing the token, to building the configuration, to calling `joinSession`, to reacting to events. Only the first step takes place on the backend.